**Q: If I have Claude fill out a form on a website, is it going to take over my Chrome tabs while I'm trying to work?**

Not if it uses the built-in browser in the Claude desktop app. The built-in browser is a panel inside the app that sits next to your task. In it, Claude can open sites, read pages, click, type, and fill forms, and you can watch each step as it happens.

The panel keeps its own tabs and history, separate from your own browser. Your Chrome stays free for you while Claude works in its own window, for example checking whether a part is in stock on a supplier's site.